**Worked example: checking one day's artifact creation by format**

Suppose that an analyst wants to know what artifact creation looked like on a particular day and how it divided among content formats. The question can be matched, piece by piece, to an endpoint in the Claude API's organization analytics API.

First, the analyst identifies the subject. The question concerns artifacts being created, and artifact-creation activity is what the Get Artifact Activity endpoint returns.

Next comes the time span. A single day is of interest, which fits the endpoint, because it reports activity for a given day.

The third piece is the grouping. Content formats are commonly identified by MIME types, the standard labels that state what format a piece of content is in. Get Artifact Activity breaks its results out by MIME type, so the division that the analyst wants is the one that the endpoint provides.

With all three pieces matched, the analyst makes a GET request to this path:

```
GET /v1/organizations/analytics/artifacts
```

One condition applies to this choice: Get Artifact Activity is a beta endpoint, listed in the beta part of Anthropic's Claude API reference on the organization analytics page titled "Artifacts".